Checking the signature on a Claude Managed Agents webhook requires a signing secret, yet the Java call below passes only a body and headers. The secret arrives through the client. When the Anthropic Java SDK client comes from `AnthropicOkHttpClient.fromEnv()`, the value for the beta `unwrap` method is taken from the environment variable `ANTHROPIC_WEBHOOK_SIGNING_KEY`.

```java
var client = AnthropicOkHttpClient.fromEnv();
var webhookEvent = client.beta().webhooks().unwrap(UnwrapWebhookParams.builder()
    .body(rawBody)
    .headers(Headers.builder().putAll(requestHeaders).build())
    .build());
```